Claude Haiku 5.5 turns the same input text into approximately 30 percent more tokens than Claude Haiku 4.5 does. Tokens are the pieces into which a model's tokenizer divides text. As an illustration, a prompt measured at 10,000 tokens on Claude Haiku 4.5 would land near 13,000 tokens on Claude Haiku 5.5. The increase is not peculiar to this model: it applies to all models that use the newer tokenizer, which Claude Haiku 5.5 shares with Claude 4.7 and later models.